**Even the list call fails**

A retailer's internal tools developer tries to fetch sessions that ran on staff computers. Every request returns 404, including the one that takes no session ID. She creates a new key, reviews scopes, and searches the settings, with no change.

The message is `Local sessions are not available.` The Compliance API returns it from the local session endpoints, including `GET /v1/compliance/apps/sessions/local`, while those endpoints are unavailable to the parent organization. Local sessions are the ones that run on users' machines.

Three properties explain her results. The response does not depend on the session ID. No customer-side key, scope, or setting changes it. It can also be temporary. She should stop changing credentials, keep her queued IDs, and retry on the next scheduled run. If the response persists, she should contact her Anthropic representative with the `request-id` header.